The team behind a language-tutoring service opens the **Rate limits** page in the Claude Console and sees a badge reading **Custom tier**. Nobody remembers negotiating special terms, and the finance lead asks what it means for the monthly ceiling on spending.

The badge reveals nothing about their arrangement: it shows **Custom tier** for every organization on Claude Platform on AWS, whatever usage tier the organization is really on. The usage tiers themselves are fixed steps. Each one pairs a set of rate limits with a monthly spend cap, and a move to a higher tier raises the rate limits and the cap together.

The tutoring service may climb without asking. Organizations on Claude Platform on AWS can move to a higher tier automatically as they build up a history of paid AWS Marketplace invoices.